**Q: Where do I manage Claude in Chrome for my organization, and is it enabled out of the box? I also want to restrict which sites it touches.**

Claude in Chrome, the extension that lets Claude work in a user's own Chrome browser, is managed in Organization settings > Claude in Chrome. That page is separate from the Built-in browser setting for Claude Cowork. The default depends on your plan: Team plans have it on, and Enterprise plans have it off. For site restrictions, the allowlists and blocklists you configure on that page apply when Claude works in the extension.